Suppose your Claude Code plugin relies on another plugin from a git-backed source, and you want users to get its `2.1.x` patches while staying off `2.2` until you are ready. The move to the newer line then happens only after two steps of yours, which are testing against the newer release and publishing a fresh version of your plugin whose range is wider. Until then, the semantic-version range that holds users on the patch line is the version constraint `~2.1.0`.